**What retry schedule and cutoff make sense for a job that deletes an EFS External Storage after removal has begun?**

Once the External Storage (Anthropic's record of your customer-owned bucket for Enterprise Frontier Safeguards, in beta) reports `status.removal_started` as `true`, have the job send the Claude Admin API delete again every few minutes. Success can take about 30 minutes, so refusals during that stretch aren't a reason to stop.

Set the cutoff at an hour. If Anthropic still refuses the delete then, contact your Anthropic account team. Handle a 503 response separately: it means that nothing changed, so the job should try the call again later.